Changing the thinking settings won't clear the 400 error that Claude Sonnet 5.6 returns when a Claude API request requires a tool call. The cause is forced tool use (`tool_choice` of type `tool` or `any`), which that model rejects under every thinking setting. The same holds for Claude Sonnet 5.5, Claude Opus 5.6 and 5.5, Claude Fable 5.2 and 5.1, and Claude Mythos 5.2 and 5.1. An alternative on these models is to keep `tool_choice` at `auto`, ask for the tool in a `user` message, and check the response for a `tool_use` block. Models outside the list, such as Claude Opus 5, accept forced calls.